# Worked example: reading results from the support-desk agent

The single agent loop kit from Anthropic includes `examples/support-desk`, a small support agent made of a router and six subagents. Each subagent was built to have a known right answer. The version before consolidation is in `app/`, and the version after is in `single_loop/`.

Suppose an engineer changes into that folder and runs the free check:

```bash
KIT_MODEL=fake python3 evals/run_eval.py --variant smoke
```

No API key is involved and nothing is spent. The check sends 19 tasks through an offline stand-in model, and a clean result confirms that the plumbing works. It yields no score, since the stand-in only follows keyword rules.

For scores, the engineer follows `RUNBOOK.md` in the same folder, which contains the real run. Claude Code audits the system, folds one subagent into a skill and tools in the main agent, and prints before and after numbers.

Four scripts in `skill/scripts/` answer the measurement questions that arise in such a migration:

- Which subagents carry the traffic, and which run together? `coupling_map.py` works that out from a trace export.
- Could a dropped handoff go unseen? `chain_coverage.py` checks that the eval has a task for every chain of subagents that production uses.
- How many tokens will the next eval run take? `estimate.py` produces an estimate from a run already measured, and afterwards shows the estimate next to the actual.
- Did the change hold? `compare.py` sets two eval runs side by side on task completion, latency, model calls, tokens and cost.